Dario supports a newsroom with a mix of Macs and Windows laptops. An editor asked him where the app keeps her login after she approves it in the browser, and Dario realized that he didn't know the answer for either kind of machine.

The newsroom uses Claude Desktop on 3P with Google Cloud's Agent Platform (formerly Vertex AI), with in-app Google sign-in. When the sign-in succeeds, the app keeps the user's Google refresh token, the credential that it later exchanges for short-lived access tokens. Claude Desktop stores that token encrypted with the operating system's secure storage, and the mechanism depends on the platform: Keychain on macOS and DPAPI on Windows. The app then closes the sign-in page. For the editor's Mac, Dario's answer is Keychain; for her colleagues on Windows, it is DPAPI.